**Testing an MCP gateway with `check-gateway`: what a run proves**

A self-hosted Claude Managed Agents server can sign a short-lived token that names an agent and send it with that agent's MCP calls. The token travels either in the `Authorization` header or, when a vault credential occupies `Authorization`, in a separate `Agent-Identity-Token` header. A vault credential is a stored secret that the server sends to the MCP server.

The `cma-server check-gateway` command sends valid and invalid tokens to an MCP gateway and prints the gateway's answers. One run exercises one header. With no extra flag, that header is `Authorization`. To exercise `Agent-Identity-Token`, add `-agent-token-header`:

```bash
./cma-server check-gateway -config check-gateway.yaml -agent agent_011CYm1BLqPXpQRk5khsSXrs \
  -url https://mcp-gateway.example.com/tickets -agent-token-header
```

Here `check-gateway.yaml` is the command's own settings file, and `-agent` is the ID of an agent that the gateway allows. A gateway that you want to test on both headers needs two runs.

The command has two blind spots, and both involve vault credentials.

First, `check-gateway` never includes a vault credential in its requests. When the receiver demands that credential before it lists tools, the run fails every time, even if the receiver handles tokens correctly. Test such a receiver in a real session.

Second, one property stays unproven by either method. A request that carries a vault credential but no agent token is a case that neither the command nor a session shows the receiver rejecting. Ask the person who owns the receiver to confirm that it refuses such a request.